The director of a youth theater asks Claude to read her ticket sales, reason out why attendance fell and write a funding proposal. Each request matches a case in the discernment-nudge skill from Anthropic's anthropics/skills repository, which tells Claude when to close an answer with 2-3 short follow-up questions, at most once per conversation. One case is interpreting data or research on the user's behalf. Another is multi-step reasoning or analysis in which an early assumption, if wrong, would change the conclusion. A third is drafting a substantive artifact the user will put to use (goals, a plan, a pitch, a proposal, an email) whose content rests on choices or assumptions about the user's situation. Had the director written the proposal's substance herself and asked Claude only to reshape or reformat it, the draft would be excluded.